**Why nobody has access after a clean first upload**

An engineer in a Claude Enterprise organization creates a plugin through the Plugins API, sees its first build become the served version, and hears from colleagues that they cannot use it. Nothing failed. Access is governed separately from serving, and the new plugin inherited whatever default installation setting its marketplace has. If no one ever set a default for that marketplace, the inherited value is `not_available`, which explains the missing access.